**Tools that an allow rule cannot wave through because they need a person**

Some tools depend on user interaction, so in the Claude Agent SDK a matching allow rule doesn't stop their calls from reaching the `canUseTool` callback. If the session is in `dontAsk` mode, where every prompt becomes a denial, such calls are rejected. An MCP server marks a tool this way, on Claude Code v2.1.199 or later, by setting `_meta["anthropic/requiresUserInteraction"]`. The `AskUserQuestion` tool gets the same treatment.